**Worked example: reading combined output from Claude Haiku 5.5 sub-agents**

An analyst runs the Python code from the Claude Cookbook recipe "Using Haiku as a sub-agent" and wants Apple's Services sales for the third fiscal quarter of 2023. Each sub-agent (a Claude Haiku 5.5 call that reads one earnings PDF as page images) has produced a report, and the reports are joined into one string. The steps below use the recipe's sample output.

**Find the right block.** XML tags label every report by quarter. The text opens with `<info quarter="Q4">…</info>`, and `<info quarter="Q3">…</info>` comes next, so the analyst goes to the second block.

**Confirm the period.** The Q3 report identifies its document type as "Condensed Consolidated Statements (10-Q excerpt)", the quarter as Q3 FY2023 and the period end as July 1, 2023. Its scope is unaudited quarterly statements plus nine-month comparisons. The filing or release date is marked "Not explicitly stated in the provided document excerpt".

**Pick the quarterly table.** Services appears in two category tables because Claude Haiku 5.5 extracted cumulative figures as well. The quarter shows $21,213 million, while the nine-month year-to-date table shows $62,886 million. In the Q4 block, the cumulative tables compare full fiscal year 2023 with 2022.

**Read across the row.** Columns run from the label to the current period, the prior-year period, $ Change and % Change, with units retained:

| Category | Q3 FY2023 (Jul 1, 2023) | Q3 FY2022 (Jun 25, 2022) | $ Change | % Change |
|---|---|---|---|---|
| Services | $21,213 million | $19,604 million | $1,609 million | 8.2% |
| iPad | $5,791 million | $7,224 million | $(1,433) million | (19.8%) |

Parentheses mark a decrease, so Services rose 8.2% year over year and iPad fell 19.8%.